Long ago, an IT coordinator at a nonprofit, Samuel, set conversations to expire after 45 days. Lately he finds much older ones piling up, all of them begun from the app's opening screen.

His organization runs Claude Desktop on third-party (3P) with Unified Claude on, where a conversation started from the home screen is a task on every device that can run tasks. Samuel set only `chatSessionRetentionDays`, which still covers Chat conversations. Home-screen conversations that are tasks fall under `taskSessionRetentionDays`, along with users' other tasks. While that key is unset, neither key deletes them, even if `chatSessionRetentionDays` is set.

Samuel should keep `chatSessionRetentionDays` and set `taskSessionRetentionDays` as well, to a number of days from 1 to 3650. On a Claude apps gateway, and before Claude Desktop 19.28495.0, the second key is named `coworkSessionRetentionDays`. Sessions that the app then deletes can't be recovered.